**Surely just looking around the Verification Portal from our internal org is harmless? We offer EFS to customers and I only want to see the screens.**

For a company that offers Enterprise Frontier Safeguards (EFS) to its customers, even a look can cause trouble. Don't open Anthropic's Verification Portal from your internal organization yet, and don't switch to that organization once you're inside the portal. Until the internal organization is linked to the one that serves your customers, either action can block that link. There is a separate procedure for getting EFS for your internal organization, and it gives the order to follow, so work through it before you use the portal from the internal side.